Clearing the spending cap that a scheduled deployment copies onto each of its sessions in Claude Managed Agents (beta) requires a null `budget`, and several languages spell that in their own way. PHP passes it through request options, as `requestOptions: ['extraBodyParams' => ['budget' => null]]`. Rust calls `.budget(Nullable::Null)`. Java hands over an empty optional with `.budget(Optional.empty())`. Go sets the field as `Budget: param.NullStruct[anthropic.BetaManagedAgentsBudgetLimitParam]()`.